# Worked example: setting up to test file transfers on a Claude Team plan

Priya maintains a connector for a document product. She wants two tools on her remote MCP server. One receives a PDF when a user asks Claude to save it to a folder, which is an upload. The other returns an export that the user requests, which is a download. Both use file transfers, an experimental feature for Claude connectors.

**Listing.** Anthropic approves file hosts for a Connectors Directory listing, so an unlisted connector has to be submitted first. Priya's connector is already listed, and she requests approval for her hosts. Approved hosts work for every user of the connector who has file transfers, so she shows the two tools only to her test accounts until launch.

**Account access.** Testing takes a Claude account with access to file transfers, and Priya isn't sure that hers has it. She emails `mcp-review@anthropic.com` with the account's email address and asks to turn on file transfers for testing. Since the account belongs to a Team organization, she adds the **Organization ID** from **Organization settings > Organization and access**. An Enterprise organization would include it too.

**Owner toggles.** On Team and Enterprise plans, an Owner must also act. Priya's Owner opens **Organization settings > Connectors**, finds **File transfers**, and turns on both **File uploads to connectors** and **File downloads from connectors**. A single toggle would do if she were building only one direction.

**Eligibility.** Priya confirms that her organization has none of these settings, which are among those that rule out the feature: HIPAA settings, zero data retention, customer-managed encryption keys, an IP allowlist, or a default workspace that keeps data outside the US.

**Test data.** She creates made-up PDFs, because tests should not use real files.